**Required-but-nullable or optional-at-the-end: which pattern for sometimes-missing fields?**

*I've shipped plenty of schemas. I want the trade-off for structured outputs on Claude Fable 5.1.*

Both address the same risk: Claude Fable 5.1, like Claude Mythos Preview and other models versioned 5.5 or lower, can skip an optional property and can't return to it after writing a later one. The primary remedy is to mark all properties as required and allow `null` for values your input might lack, for example `"type": ["string", "null"]`. Its price is that each nullable property counts toward the 16 union-type parameters allowed per request. If you prefer to keep optional properties, list them after the required ones. Those still count toward the separate limit of 24 optional parameters.